**Q: New user here. If I give unified Claude on Claude Enterprise a spreadsheet and ask for a memo, do I get advice or an actual memo?**

You get the memo. In unified Claude, which combines chat and Cowork, a request that needs code or files is one where Claude does the whole task and returns a finished document, analysis or deck for you to review. One example prompt: "Analyze this spreadsheet, flag the three biggest variances from last quarter, and put the findings in a short memo."

A quick question still gets a quick answer. Note that organizations using zero data retention for Claude Code, the HIPAA-ready configuration, or customer-managed encryption keys can't use unified Claude yet.